**Finding the right Zoom Video SDK Windows sample**

Four sample projects accompany the Zoom plugin's guide to the Zoom Video SDK on Windows. Native Win32 work with the Canvas API is shown in `ZoomVideoSDK.Win32`. For C#, `ZoomVideoSDK.WinForms` covers WinForms with Raw Data and `ZoomVideoSDK.WPF` covers WPF with BitmapSource. The shared C++/CLI bridge has its own project, `ZoomVideoSDK.Wrapper`. All four sit in the folder named `videosdk-windows-dotnet-desktop-framework-quickstart`.